**Ready-made wording for routine development tasks**

A developer who needs to understand unfamiliar code, chase a bug, modernize old code, add tests or open a pull request can start from an established pattern of requests to Claude Code. A line such as "find the files that handle user authentication" is one instance, and it should be reworded to fit the project at hand. The same patterns apply whichever Claude Code surface is in use. These patterns are called prompt recipes.